Matt Pocock's Skills is a Claude marketplace plugin whose listing says its 21 agent skills address four core failure modes of working with AI agents. The four, in the order the listing gives them, are misalignment, verbosity, non-functional code and architectural decay. Each failure mode is paired in the listing with particular practices from the collection that are meant to counter it.